`POST /v1/organizations/spend_limit_increase_requests/{id}/deny`, the Spend Limits API endpoint that declines a member's request for a higher spend limit, is idempotent on `denied`. Denying a request that is already denied returns 200 with the existing resource. An attempt to deny a request that is already approved is rejected, which lets automation distinguish a retry from a conflicting decision. The Spend Limits API is available to Claude Enterprise organizations only.